**First time calling `validate_repository`. Is `ref` mandatory, and what happens if I leave it out?**

Only `repository_url` is required. In the Claude Enterprise Plugins API, that field of the JSON body is the `https://` URL of a public repository on github.com. `ref` is optional and takes a branch name or a full 40-character commit SHA. Omit it or send `null`, and validation reads the branch a synchronization would read, usually the repository's default branch.

```python
client = anthropic.Anthropic()

report = client.organization.plugin_marketplaces.validate_repository(
    repository_url="https://github.com/example-org/claude-plugins",
)
```

The report from this Python SDK call has `ref: null` when the default branch was read, because no branch was named. The report's `ref` echoes a branch name that you pass, and it is also `null` for a commit SHA or an archive.